Anthropic's customer case study on Atlassian, the maker of Jira and Confluence, closes by saying that where Atlassian takes its AI agents next rests on two problems. The first is its customers' workflows, and the second is its customers' context. Both are described as problems the company wants to keep solving for customers. The case study is titled "How Atlassian builds AI agents teams can trust with Claude and Google Cloud."